A misconfiguration can stay hidden until the first API call when the TypeScript `AnthropicGoogleCloud` client for Claude Models on Google Cloud (Anthropic managed) looks up its GCP project lazily from Google credentials. That lazy lookup applies when the project is set neither as an option nor through `ANTHROPIC_GOOGLE_CLOUD_PROJECT`, and no `baseURL` is supplied. To surface the failure early, code using `@anthropic-ai/google-cloud-sdk` awaits `client.ready`.

```ts
import { AnthropicGoogleCloud } from '@anthropic-ai/google-cloud-sdk';

const client = new AnthropicGoogleCloud({ workspaceId: 'wrkspc_...' });
await client.ready;
```